**Money, counts, rates and years: four formats compared**

The datapack-builder skill, part of Anthropic's Investment Banking plugin in the anthropics/financial-services repository, tells Claude how to format each kind of value in the Excel data packs that it builds. Rules 1 to 3 each list trigger words, meaning terms that signal which format a metric takes. Rule 4 covers years.

| Rule | Kind of data | Format | Display |
|---|---|---|---|
| 1 | Financial data (measuring money) | `$#,##0.0` for millions, `$#,##0` for thousands | Negatives as $(123.0), not -$123 |
| 2 | Operational data (counting things) | `#,##0` with commas, no $ | Negatives as (123) |
| 3 | Rates and ratios | `0.0%` | 15.0%, not 0.15 |
| 4 | Years | Text or custom | 2022, 2023A, 2024E, not 2,024 |

Rules 1 and 2 differ on whether the number measures money or counts things. Revenue, Sales, Income, EBITDA, Profit, Loss, Cost, Expense, Cash, Debt, Assets, Liabilities, Equity and Capex trigger the currency format. Units, Stores, Locations, Employees, Customers, Square Feet, Properties and Headcount trigger the plain number format. Both rules put negatives in parentheses, and Rule 2 describes its (123) form as consistent with the rest of the table.

Rule 3 applies to Margin, Growth, Rate, Percentage, Yield, Return, Utilization and Occupancy, all shown to one decimal place.

Rule 4 guards against one specific error. A text or custom format prevents comma insertion, which would turn the year 2024 into 2,024.